**Q: How much content goes in each of the four boxes on a strip profile page?**

The fsi-strip-profile skill in Anthropic's investment-banking plugin (anthropics/financial-services) calls those boxes quadrants and gives each one a target:

- **Company Overview:** 6-8 bullets minimum, covering items such as HQ, founding date, employees, CEO/CFO and ticker.
- **Business & Positioning:** 6-8 bullets on topics such as revenue drivers, products, market share % and competitive moat.
- **Key Financials:** either a table with 8-10 rows or a chart plus 4-5 key metrics.
- **Fourth quadrant:** 5-7 bullets on ownership %, recent M&A, developments and catalysts.

Key Financials is the one quadrant whose target is a table or chart instead of a bullet count.